`run_turn` in `shopping_agent_sdk`, the Agent SDK runtime of the `anthropics/commerce-agents` shopping agent, does the grounding on the host side for earlier models. It performs the reads that the grounding rules call for and appends their results to the message, while the terms rule remains a rule in the prompt. Closing a turn is handled by a hook: with an earlier model, a post-tool-batch hook ends the turn on its chips, and with an older CLI the model writes a closing line instead.